A product designer who prototypes on a Mac wants to try running an agent's tools locally and asks whether her machine qualifies.

The OpenShell quickstart for Claude Managed Agents, which runs each session's tool calls in an NVIDIA OpenShell sandbox on the user's machine, lists three macOS conditions. The Mac must have Apple silicon. It must run Docker Desktop with host networking on. And Enhanced Container Isolation must be off in Docker Desktop.

So she checks her chip first, then confirms those two Docker Desktop settings. The general host requirements also apply on macOS: Docker 28 or later, `jq` 1.6 or later, the `ant` CLI 2.0 or later, and a login shown by `ant auth status`. For other doubts, OpenShell's support matrix is at https://docs.nvidia.com/openshell/latest/about/support-matrix.